# Troubleshooting `anthropic.session.turn` spans

The Claude API emits an `anthropic.session.turn` OpenTelemetry span for a turn in a Managed Agents session, meaning the agent's work on one session thread for one trigger.

**The span's status is neither `OK` nor `ERROR`.** Check how the turn ended. The status stays unset when a `user.interrupt` event stops the turn, and when a new message ends it ahead of the agent's final response.

**One piece of work is split across two turn spans.** The agent probably read a new message mid-turn, which ends that turn and starts another. This split doesn't occur on a thread that uses async tools, where the message joins the current turn.

**A turn appears as the root of its own trace.** A turn has no parent when its trigger isn't a session request, another thread's turn or a retry. The end of a workflow run is an example. A turn started by another thread's turn, or by its reply, nests under that turn's span, and a retry after `session.thread_status_rescheduled` shares the retried turn's parent.

**A turn is missing.** A turn's spans follow the sampled flag of the request that led to it, so look at that request's flag. If a new message ended a turn that the API didn't emit, the turn after it isn't emitted either.

**A turn arrived although sampling was off.** The API emits a turn that starts when a workflow run ends, even if the session's requests had the flag off.

**`user.id` is absent.** The turn's span has it only when all of the turn's messages share one ID. Once a message with a different ID arrives, the spans under the turn lack it too.